A spreadsheet lists which of Mateo's build servers run which Claude Code version, and it is always out of date. He also wants to see how full each machine is.

Three Prometheus series from the Claude Code self-hosted runner answer both questions. The runner is the process that executes Claude Code cloud sessions on your own hosts (self-hosted environments are in public beta on Team and Enterprise plans), and it serves these at `GET /metrics`:

- `claude_code_self_hosted_runner_info{runner_id,version,client_label}` always has the value `1`. The information is in its labels, which makes it useful for fleet inventory and for detecting version drift.
- `claude_code_self_hosted_runner_capacity` reports the configured `--capacity`.
- `claude_code_self_hosted_runner_active_sessions` reports the sessions running now.

Mateo replaces the spreadsheet with a panel built on the `version` label, and he charts active sessions beside capacity for each runner.